A platform engineer named Tomasz keeps a spreadsheet where he marks Claude's generated snippets as "good" or "bad". When a colleague asks what "bad" means, he realizes that he has been mixing several different problems into one column.

The prompt evaluation in Claude Academy's "Claude with Google Cloud's Vertex AI" course separates the quality of generated code into three criteria:

- **Format**: the response contains only the requested code type (Python, JSON or Regex), without explanations.
- **Valid Syntax**: the code actually parses correctly as the language it was meant to be.
- **Task Following**: the response directly addresses the request and is accurate.

With these three labels, Tomasz can tell apart a regex wrapped in a paragraph of commentary (a Format problem), a JSON object with a missing brace (a Valid Syntax problem) and a Python function that parses but solves the wrong task (a Task Following problem).